Plenty of visitors reach Chloe's meal-kit website, but few buy, and she wants to see at which stage people drop away.

The funnel analysis pattern in the `sql-queries` skill of Anthropic's data plugin flags each step per user, grouped by `user_id`, and then sums the flags. This excerpt keeps the first two of its four steps:

```sql
WITH funnel AS (
    SELECT
        user_id,
        MAX(CASE WHEN event = 'page_view' THEN 1 ELSE 0 END) as step_1_view,
        MAX(CASE WHEN event = 'signup_start' THEN 1 ELSE 0 END) as step_2_start
    FROM events
    WHERE event_date >= CURRENT_DATE - INTERVAL '30 days'
    GROUP BY user_id
)
SELECT
    SUM(step_1_view) as viewed,
    SUM(step_2_start) as started_signup,
    ROUND(100.0 * SUM(step_2_start) / NULLIF(SUM(step_1_view), 0), 1) as view_to_start_pct
FROM funnel;
```

`MAX` gives a user 1 for a step however often the event occurred. Conversion divides the next step's sum by the previous step's, as a percentage rounded to one decimal, and `NULLIF` guards against division by zero. The full pattern continues through `signup_complete` and `first_purchase`.